The **Cloud gateway** screen is the sign-in screen that the Claude Code command-line tool shows on a device set up for Claude for Government, where Claude Code is in early access. It displays the agency's gateway address, and on a correctly configured device it is the only sign-in option. To check it, start `claude` in a terminal as a user who has not signed in. Someone who has already used Claude Code on that device runs `/login` at the Claude Code prompt to reach the screen.